Quo is a plugin listed in the Claude marketplace. Its listing describes Quo as a next-generation business phone system, one that helps teams engage customers, collaborate internally, and scale communication with AI. The listing adds that this happens "without losing the personal touch." That description is the listing's own account of the product.